A provisioning tool for a Claude Platform organization might list what already exists, create something new for a team, manage that team's membership and archive it later. Each of those actions is available via API for workspaces. The create, list and archive operations, along with member management, are described on the Workspaces page at `https://platform.claude.com/docs/en/manage-claude/workspaces.md`.